A finance lead wants to package her department's processes for Claude Cowork. She has a dozen candidates on a whiteboard and no idea which to build first or how elaborate the first version should be.

According to Anthropic's Claude Cowork product guide, most teams building their own plugins start with a single skill for their most repetitive task and grow from there. A skill is a step-by-step playbook, written as a Markdown file with instructions. Following that pattern, she would pick the one task her department repeats most and write only that skill.

The guide describes subagents as a later addition. A subagent is a purpose-built assistant that runs in its own context window, and teams add one when a job is big enough to warrant its own isolated context.